**`/mnt/memory/` and the store's name**

`/mnt/memory/` is where a Claude API memory store (a container for agent memories, created through a beta endpoint) gets its directory inside a Managed Agents session. The directory is based on the store's `name`. The name is converted to lowercase, and each run of characters that are not ASCII letters or digits is replaced by a single hyphen. Under this rule, `Team A / Q3 Notes` becomes `team-a-q3-notes`. The session's memory store resource reports the exact path in `mount_path`.